While debugging a workshop program, a junior developer named Sam prints the API response, hoping to read what one model told another. The text isn't readable, and Sam suspects a bug.

Nothing is broken. The program is `04_advisor.py` from the Building blocks code-along in Anthropic's `anthropics/cwc-workshops` repository. It uses the advisor tool, a beta server tool (`advisor-tool-2026-03-01`) through which the executor, the model on the request, consults an advisor model mid-turn. In the demo, Haiku 5.5 is the executor and Opus 5.5 advises.

The advice comes back as an `advisor_redacted_result` block. On the 5.5 models it is encrypted, and only the executor can read it. Sam's code has one job with that block, which is to pass it back unchanged. What Sam can read is the plan Haiku 5.5 writes and the final lines showing what each model billed.